Preparing a witness, an employment lawyer at a retail chain finds that an email puts a warning meeting in one week while a manager's notes put it in the next. He wants the timeline to tell him which date is right.

It will not pick one. Resolving contradictions is listed among the things the /chronology skill does not do, in the litigation-legal plugin of Anthropic's GitHub repository anthropics/claude-for-legal. When two documents say different things about when an event happened, the skill tells Claude to put both entries in the chronology with a flag. Settling the conflict is counsel's call, and it may require a witness interview or further discovery. The lawyer therefore sees both dates marked in the timeline and decides how to establish the correct one, possibly by asking the witness.